**A test that asserts every response contains thinking**

A test suite checks each Claude API response for a thinking block and fails now and then on simple prompts. No configuration of effort will make that assertion safe: with adaptive thinking, Claude replies directly whenever it can, and a block isn't guaranteed at any level. The useful question is whether the skipped requests actually called for more reasoning. If they did, increase effort. If they didn't, the missing block is normal behavior.